Signup is the right moment to create an end customer's user profile when a delay stands between creating the profile and the serving platform receiving it. Waiting until just before the customer's first request leaves little time for the profile to arrive. The platform with this delay is Claude Models on Google Cloud (Google managed), which a newly created user profile can need a minute or more to reach.